Scheduled task deletion by a user has three consequences for a Claude Enterprise organization that uses the Compliance API. First, the sessions that the task's runs started are deleted along with it. Second, the Compliance API offers no way to recover those sessions, so their transcripts (the prompts, responses, and tool calls and results of each conversation) are out of reach there. Third, the deletions of those sessions are not recorded in the Compliance API's Activity Feed.